`--profile directory` is a flag for `claude plugin validate` that finds problems that would get a plugin refused by Anthropic's directory, the catalog used on claude.ai and in Cowork. It requires Claude Code v2.1.305 or later. Run it in your shell with the path to your plugin directory in place of `./your-plugin`. The command covers only a subset of the directory's checks, so also work through the plugin pre-submission checklist on claude.com.

```bash
claude plugin validate ./your-plugin --profile directory
```